**Using Google Drive content in a Cowork project**

Drive content can be part of a Cowork project on your computer as a link, with no copy stored in the project; Claude opens the item through Google Drive. This needs an organization that runs Claude Desktop with its own model provider, with both the project coordinator turned on and the Google Drive connector set up. You can include a Drive folder during project creation. Afterwards, go to **Context** on the project's page, select **+**, and pick **Add a Google Drive folder** or **Add a Google Drive file**.